**I'm new to Claude Code. Where do subagent conversations get saved, and how do I find a subagent's ID?**

Each subagent's transcript, the record of its conversation, is saved as its own file in this location:

```text
~/.claude/projects/{project}/{sessionId}/subagents/agent-{agentId}.jsonl
```

The `{agentId}` part of the file name is the agent ID, so listing the `subagents` directory for your project and session shows the IDs. You can also skip the file system and ask Claude for the agent ID directly. Having the ID is useful when you want to reference one subagent explicitly, for example when asking Claude to resume it.